**I'm new to this and my days are a mess of half-formed ideas and Slack threads. What does Anthropic's Asana article say to do before handing anything to an agent?**

It recommends thinking the work through and structuring it first, in three steps. Begin with your own material: bring Claude the unstructured pieces of your day, such as an idea, a Slack conversation, or notes scattered across documents. Then use Claude as a thinking partner, debating and discussing until the next steps are clear. Finally, log whatever is actionable to the Work Graph, Asana's model of related tasks, projects, goals, and conversations. In practice that means moving items into projects and tasks, where agents and colleagues can pick them up. The advice appears in "Agents you can coach: how Asana builds human-agent teams with Claude" (September 29, 2026).